When a new product manager is about to join and needs a 30-60-90 day plan, the request can go to a people operations plugin listed in the Claude marketplace on claude.com. Its sample onboarding prompt reads "Create a 30-60-90 day onboarding plan for a new product manager." Onboarding sits beside recruiting, performance reviews, compensation analysis and policy guidance in the description of that plugin, which is named Human Resources.